An expected `summary.md` fails to appear right after an agent wrote it to `/mnt/session/outputs/` in a Claude Managed Agents (beta) session. The remedy is a short delay followed by another listing, since outputs show up a little after the agent finishes writing them. As soon as the file has an entry, it has been uploaded in full. The list to recheck is the session-scoped one from the Files API, fetched in Python with `client.beta.files.list()`, a `scope_id` and the `managed-agents-2026-04-01` beta header.